**Matching an agent's task to a tool set**

For a Claude Code plugin agent that runs tests, Anthropic's plugin-dev agent-development skill lists `Read`, `Bash` and `Grep` as the common tool set. Code generation pairs `Read` and `Grep` with `Write`, and read-only analysis pairs them with `Glob`. An agent that needs full access either leaves the setting out or uses `["*"]`. Each set is written as an array in the frontmatter field `tools`, shown here for read-only analysis:

```yaml
tools: ["Read", "Grep", "Glob"]
```